Leaving the charset out of the `Content-Type` header is valid when uploading a plugin or calling `validate_archive` in the Plugins API for Claude Enterprise organizations. If the header does name one, it has to be UTF-8, ISO-8859-1, or US-ASCII. Any other charset makes the request fail with `400`, and `error.details.error_code` then reads `unsupported_charset`.